**Q: My siege run died a few hours in. Am I right that giving the same command again in the same folder picks up where it stopped?**

Yes. When `/math-proof:siege` (from the math-proof plugin for Claude Code) finds that `state.md` already exists in the run directory DIR, it treats the invocation as a resume. It first checks that `DIR/problem.md` holds the same problem you gave, comparing text while ignoring differences in whitespace and line endings, or using `cmp` for a file. If the problem matches and the run isn't finished, it reads the problem and `state.md` and continues from the phase recorded there. Steps whose output files already exist are never redone, and `DIR/problem.md` is never rewritten.